"Several cases ignore the allergy note," says the rationale for a proposed prompt change to a meal-planning app on the Claude API. The developer wants to check the claim and faces hundreds of transcript files with no pointer to the right ones.

In eval hill-climbing, the analyzer (the subagent that reads train transcripts and proposes a change) should quote the relevant lines verbatim for every trace it cites and append the trace file path. `<vN>` is the round's variant, and `<k>` identifies the rep, one repeated run of a case:

```
<vN>/traces/<case_id>_rep<k>.json
```

If the full viewer built `report.html`, the analyzer also adds a deep link that opens that exact rep with one click:

```
report.html#tab=transcript&ex=<case_id>&cmp=<vN>&rrep=<k>
```

Without the full viewer, the quote and file path serve as the evidence.